A test session in the Claude Console's inline session runner is the fastest way to check an agent's system prompt and tool selection in Claude Managed Agents (beta). The developer starts the session right after configuring the agent, sends messages and watches the event stream, which shows whether the prompt and the selected tools produce the expected behavior.